**Open-ended types in `BetaComplianceReviewItem`**

`BetaComplianceReviewItem`, the object that `GET /v1/compliance/review/items/{item_id}` returns in the Claude API's beta Compliance API, has six fields whose set of types can grow: `actor`, the `provider` of a federated actor (a cloud identity), `details`, `content`, `content_unavailable_reason` and `read_reason`. Code that parses these items should accept a `type` it doesn't recognize in any of them.